`ONBOARD.md` in Anthropic's oncall-kit explains how to handle a wrong diagnosis from the Claude on-call agent. The engineer says so in the thread and includes what they found. According to the guide, the agent logs the correction. If the mistake exposes a gap in a playbook, one of the markdown files that define its behavior, the agent also proposes a playbook fix as a pull request for a human to review.